Picking Claude Sonnet 5.6, Claude Opus 5.6, Claude Fable 5.2 or Claude Mythos 5.2 for a project on Amazon Bedrock means choosing a model not listed there for `role: "system"` entries in `messages`, despite Claude API support. The listed choices are Claude Sonnet 5.5, Claude Haiku 5.5, Claude Opus 5.5, 5 and 4.8, Claude Fable 5.1 and 5, and Claude Mythos 5.1 and 5, through the Messages API only. This is Amazon Bedrock's availability for mid-conversation system messages, distinct from the `bedrock-runtime` listing.